# Worked example: preparing Claude Tag for an engineering workspace

Priya is an Owner of a Claude organization on the Team plan. She has just launched Claude Tag, which puts Claude in her company's Slack channels; the product requires a Team or Enterprise plan. Her interest began with a post at claude.com/blog/ai-ci-cd-on-call describing how Anthropic runs Claude Tag in production as the first responder for its CI/CD failures, and she wants her engineers to start using it too.

**Planning.** Launch is done, so she opens academy.claude.com/tutorials/claude-tag-admin-guide. The Claude Academy admin guide for Claude Tag is a tutorial on what follows launch, and it covers her three open questions: access, spend, and how to roll out in phases.

**Reachability.** Before connecting the issue tracker, she sends Claude Tag's network requirements to the team that runs it. Those requirements spell out what a company's services have to allowlist for Claude to reach them.

**Placing access.** Priya has a bundle, which is a named set of connectors, repositories, domains, plugins, and instructions that can be added in several places. Because bundles pass down from Slack to workspaces to channels, the level she chooses decides who gets it. At the Slack level it would apply everywhere. At the engineering workspace, all of that workspace's channels would inherit it. She starts with a single channel: on the **Channels** tab at `claude.ai/admin-settings/claude-tag` she opens `#builds`, clicks **Add** under **Claude's access**, and picks **Bundle**. The bundle adds to whatever `#builds` already inherits.

**Checking.** In a new thread in `#builds` she asks:

```text
@Claude pull the five most recent issues from our issue tracker and post them here
```

Claude posts the five issues, which shows that the tracker is reachable from that channel.